**Unblocking other accounts on a single computer**

An organization may want Claude Desktop to accept other accounts on one device while the block stays in place elsewhere. This takes three steps by the person at that device: sign out of the organization, quit Claude Desktop, and open the application data directory to delete `saved-org-lock.json`. As long as **Block other accounts after a member signs in** stays on in the Enterprise Admin Console, a later sign-in to the organization on the same device brings the block back.